When the prompt or the agent's instructions come from the end customer, two kinds of infrastructure product end up in the same Claude Platform class. In one, customers send prompts and receive Claude's responses passed through, which describes a model gateway or resold API access. In the other, customers instruct their own agents and receive whatever those agents produce, which describes an agent or app builder. Claude Platform lists both as typical promptable offerings.